`limit` is an optional numeric query parameter of the Claude API's List Invites endpoint (`GET /v1/organizations/invites`). It sets how many items each page of results contains. The default is `20`, the minimum is `1` and the maximum is `1000`. This request asks for pages of 100 invites:

```bash
curl "https://api.anthropic.com/v1/organizations/invites?limit=100" \
    -H 'anthropic-version: 2026-10-21' \
    -H "Authorization: Bearer $ANTHROPIC_API_KEY"
```